`max_tokens` can be lowered per model under `models.settings` in self-hosted Claude Managed Agents. When upgrading from 0.16.0 or earlier, this matters if you reach `claude-opus-4-6` or `claude-opus-4-7` through a model gateway or Amazon Bedrock, and requests for 128,000 output tokens are refused or throttled there. In that case, give those models this value:

```yaml
max_tokens: 64000
```